`end_turn` doesn't guarantee content in a Claude Messages API response. Sometimes this `stop_reason` comes with an empty response of exactly 2–3 tokens and no content. The typical explanation is that Claude determined the assistant turn was complete, particularly after tool results. A Python check combines the stop reason with a test on `response.content`:

```python
response = client.messages.create(
    model="claude-opus-5-6", max_tokens=1024, messages=messages
)

if response.stop_reason == "end_turn" and not response.content:
    print("Empty response")
```